**I want traces for most of my Message Batches but none for the huge nightly one. Must I disable the whole telemetry destination overnight?**

No, the control works per batch. As the Claude Platform release notes described on December 10, 2026, you turn off a batch's `anthropic.messages.create` spans by sending its create request with a `traceparent` header in which the sampled flag is off.

In your setup, add that header only to the request that creates the nightly batch. The header belongs on the create request, so the decision is made when you submit the batch. It's a useful switch for big jobs, because the Claude API emits these spans as it processes a batch's requests and a large batch can send many of them.